**Cleaning up old telemetry destinations: the action for each step**

A cleanup job on Claude Platform on AWS first enumerates destinations with `GET /v1/organizations/telemetry_destinations`, which needs `ListAccountTelemetryDestinations`. It then reads one with `GET /v1/organizations/telemetry_destinations/{id}`, which needs `GetAccountTelemetryDestination`. Running a test means sending `POST /v1/organizations/telemetry_destinations/{id}/test` under `TestAccountTelemetryDestination`. Finally, `DELETE` on the `{id}` path removes the destination and requires `DeleteAccountTelemetryDestination`. Reading and deleting share a path but not a permission.